"We're on Bedrock" is all the handover note says. The engineer inheriting a car-rental firm's fleet tool, in which Claude operates a desktop booking client, wants to upgrade it to Claude Sonnet 5.6 and cannot tell whether that is possible.

The answer depends on which Bedrock offering the note means, because the computer use tool (screenshot, mouse and keyboard control through the Messages API) has a different model list on each. Amazon Bedrock (bedrock-runtime) lists Claude Fable 5.2, Claude Mythos 5.2, Claude Opus 5.6 and Claude Sonnet 5.6; Amazon Bedrock lists none of those four. In the other direction, only Amazon Bedrock lists Claude Mythos 5.

Both have Claude Fable 5.1, Fable 5, Mythos 5.1, Opus 5.5, Opus 5, Opus 4.8, Sonnet 5.5, Sonnet 5 and Haiku 5.5 available. The upgrade works on bedrock-runtime; on Amazon Bedrock, Claude Sonnet 5.5 is the highest-numbered Sonnet listed.